**We rolled out Claude Code and I assumed delivery would speed up on its own. It hasn't really. What are we missing?**

Adopting the tool may not be enough if the process around it stays the same. Many engineering teams keep the approval gates, reviews, handoffs, and policies they had before, and that stalls the productivity gains from agentic coding solutions like Claude Code. Code gets written faster, then waits on steps that still run at human speed.

This is the problem that "The AI-native SDLC playbook", a Claude Academy course, sets out to address. SDLC means software development lifecycle, and the course covers integrating Claude across each of its stages so that reviews and approvals can keep up with AI-written code.